The "Wanted connectors" list in Claude for Legal's CONNECTORS.md names integrations that would make specific plugins significantly more useful, several of them for `ip-legal`. IP management systems (Anaqua, Clarivate IPfolio, AppColl, Patrix, Alt Legal, FoundationIP) would give full docket sync for portfolio tracking. USPTO TSDR / Trademark Status would supply trademark status and deadlines for brand management. Jira / Linear / Asana would let OSS (open-source software) clearance monitor and respond to incoming tickets. The list also asks for USPTO access by customer number, covering full portfolio status and deadlines rather than just per-application lookup.